Median latency, the typical wait, is what the `/claude-api latency-optimize` workflow measures by default for a Claude application, and the default includes no numeric target. The median is the middle request, also written p50. The workflow states this as an assumption. It departs from the default when the user has spoken of slow outliers, a deadline or a target.